A short, loosely worded request can look like the economical option in Claude Code, but it tends to be the expensive one. Lacking clear instructions, Claude is forced to dig through more of the codebase and do its own reasoning, and all of that activity lands in the context window, the limited space for its working memory. The total ends up well above what a longer, precise request would have used. The habit that avoids this cost is writing specific, detailed prompts.